**`connection closed before the tool call was answered` in Claude Code**

```text
MCP server "<name>" connection closed before the tool call was answered. The tool may have run: check whether it did before running it again.
```

Claude Code shows this error when a tool call to an HTTP MCP server or a claude.ai connector lost its connection before the server answered. Claude Code therefore can't tell whether the tool ran. Running the call again could repeat its action, for example by creating a second issue. First check, in the service the tool acts on, whether the action happened.